**Test setup complains about "Another organization's External Storage". I inherited this AWS account and don't know its history. What is the message telling me?**

An External Storage is Anthropic's record of a bucket. In customer-owned Amazon S3 storage for Enterprise Frontier Safeguards (EFS, in beta), this check fails when another Anthropic organization has used part of your setup, or when your bucket name is in use in a different AWS account. Storage destinations of a deleted organization can count too.

If another organization did use the inherited account, you can keep it. Confirm that you deployed the file that the **Connect storage** dialog gives you for this bucket, then test again. A repeat failure calls for a new bucket name with its own key and roles.